Broader adoption and deeper usage of Claude across one fintech development team followed two model releases. Claude Sonnet 3.7 brought significantly better instruction handling and reasoning, but it was Claude Sonnet 4.0 that supplied the level of performance the company required. The team credited Sonnet 4.0's enhanced ability to follow instructions and act with precision. This account belongs to CRED, the Indian fintech platform, as told in Anthropic's customer story.